Different kinds of brand evidence come through different MCP connectors. Sales call transcripts and analysis arrive from Gong, and meeting transcripts and notes from Granola. Color, typography and design tokens come from design systems in Figma. For SharePoint, OneDrive, Outlook and Teams the connector is Microsoft 365; for cloud-stored brand docs, decks and style guides it is Box; for Jira context and deep search of Confluence it is Atlassian. This mapping belongs to the Brand Voice plugin that Tribe AI built for Claude Cowork.